# Long-Running Sessions in the Claude Agent SDK

The Claude Agent SDK does its work through a `claude` CLI subprocess that it spawns and supervises. When that work never really ends, the long-running session pattern is the fit: container instances stay up persistently, and one container often hosts several SDK processes at once.

Three kinds of agent benefit most: those that act autonomously, those that serve content, and those that absorb a high volume of messages. An email agent that triages incoming mail and answers it is one example. A site builder that gives each user an editable site, served through container ports, is another. A chat bot fed by continuous traffic from a platform like Slack is a third.

## Structure of the container

Clients reach the container through an HTTP or WebSocket endpoint that it exposes. Inside, every active session is mapped to a long-lived query, and behind that query sits its CLI subprocess.

## Keeping a session open

The two SDK languages use different mechanisms for a conversation that continues over many turns:

- In the **TypeScript** SDK, streaming input adds new turns to a session that is already active.
- In the **Python** SDK, `ClaudeSDKClient` holds the session open from one turn to the next.

## Keeping subprocesses warm

Pre-warming means getting subprocesses ready before traffic arrives. The TypeScript SDK offers two calls for it, and the choice depends on the working directory. `startup()` is the normal call for warming subprocesses ahead of incoming requests. When a session's working directory stays unknown until its first request comes in, `prewarm()` takes the place of `startup()`.